Anthropic's SDK thread helper handles the bookkeeping of message threads, a beta feature of the Claude Messages API, and is a better choice than setting the `thread` field by hand. It attaches the `message-threads-2026-08-12` header, issues the create request on the first turn, drops `system` and `tools` from continue requests, and tracks the full conversation. That record lives only in memory. An application whose conversation has to outlast the process must maintain a copy of its own.